Before the holiday rush, a workforce planner at a hotel group wants an internal app that can create and adjust the routing setups for both agents and consumers in Zoom Contact Center. He finds a permission whose description mentions only agents and wonders whether a second one is needed.

The permission is the classic OAuth scope `contact_center_routing_profile:write:admin`. The classic scopes reference in the Zoom plugin for Claude gives its description as "Edit agent routing profile", yet the associated APIs reach further than that wording. They include Create an agent routing profile, Update an agent routing profile's details and Delete an agent routing profile. They also include Create a consumer routing profile, Update a consumer routing profile's details and Delete a consumer routing profile.

One scope thus covers creating, updating and deleting both kinds of profile, so his app requests that one.